An open-source maintainer's bot reads two kinds of text: bug reports written by strangers, some containing official-looking markup, and the project's source files, which Claude edits. The maintainer wants to defang the first without damaging the second.

The bot uses async tools on the Claude Messages API, so a long build is answered with `status: "running"` and its result follows later. Third-party text should have its angle brackets escaped before it goes into a tool result: `<` becomes `&lt;` and `>` becomes `&gt;`. In Python:

```python
def escape_brackets(text):
    return text.replace("<", "&lt;").replace(">", "&gt;")
```

The bug-report tool applies this function. The file-reading tool skips it, because text that Claude must see exactly, such as source code that it edits, is the exception. Escaping lowers the risk of prompt injection, where embedded text tries to redirect Claude, but doesn't remove it.